**Does the Claude API follow a 301 or 302 when it exports traces? Most HTTP clients do.**

It doesn't. When the Claude API delivers OpenTelemetry spans and the endpoint replies with a redirect, the delivery fails with "Redirect (status 3xx)". Find the URL that the endpoint redirects to and set that as the destination's URL.

A `3xx` response also makes the API disable the destination, and spans dropped while it's disabled aren't sent afterward. To recover, open the destination on the Claude Console's OpenTelemetry settings page with the **Workspace** filter on **All**, correct the URL, click **Save**, check it with **Send test**, and click **Enable**. If the **OTLP endpoint URL** host changes, enter the header values again, and give any **Traces endpoint URL** the same new host or clear it.